**Confirming that a pass matches the approved plan**

What an eval runner is about to execute may differ from what the user signed off on. For a Claude-powered app under hill-climbing, the check is made ahead of each full pass using four figures: how many cases, how many reps, which model, and the estimated cost. A mismatch in the number of cases between the dry run and the plan halts the pass; it is not merely noted. This gate in the `/claude-api hillclimb` workflow is called printing the resolved scope.